Error wrapping is one of the jobs of the Claude SDK tool runner (beta), the helper that runs tools when Claude calls them. If a tool throws an exception, the runner catches it and by default sends it to Claude as a tool result flagged `is_error: true`, which gives Claude the chance to respond. That result holds the exception's message, or in Python its type and message. The full stack trace is not included.